An investment banking associate preparing for a client meeting needs a target company's financials and also what its management said on the latest earnings call. He usually gets the numbers in one window and reads the transcript in another, stitching the two together in his notes.

In Claude for Financial Services, the S&P Global connector covers both. It gives access to Capital IQ Financials, earnings call transcripts and more, essentially an entire research workflow. The link runs over a Model Context Protocol (MCP) connector, which connects Claude directly to the provider. The associate asks in natural language for the financials and for management's comments on the call, and Claude answers with source citations. His bank needs Claude for Financial Services plus a valid license to connect to S&P Global before the connector is available to him.